Robotics is still short of training data, and building synthetic environments is difficult. Mauricio Pereira, an MIT robotics graduate and the person who runs Coat Robotics, brought that problem to the Claude Opus 4.8 Build Day hackathon. There he met Jake Stevens, a computer-vision graduate of the Rochester Institute of Technology who runs Luminal, a startup working on speeding up AI models. Together they built Custom Universe, which finished third at the event.